**We already run static analysis on every build. What would Qodo with Claude find that those tools don't?**

According to Anthropic's customer story, Qodo with Claude detects complex security vulnerabilities that syntax analysis tools miss, as well as subtle behavioral issues that traditional static analysis tools miss. The story attributes this to what it calls Claude's human-like understanding of how teams build software. It also quotes a Qodo customer after Qodo identified a critical security vulnerability: "This issue was very hard to catch for engineers after hours of investigating."